Step 9.6 of the desk settlement procedure in the fictional Acme Insurance manual, used by the desk_agent eval in anthropics/claude-cookbooks, handles the deductible. It subtracts the deductible from the vehicle amount (the repair cost or total loss figure from step 9.5), never going below zero, unless manual section 3.1 waives it. The waiver based on fault requires two things together: the insured is 0% at fault, and the other carrier has accepted 100% liability.